An internal-tools developer at a design agency is building an admin page and has been asked to add a panel showing the personal settings that each member of the team has chosen. She wants to know whether an API call returns them, and whether it is a finished feature.

Anthropic's Compliance API has an endpoint for this purpose:

```
GET /v1/compliance/organizations/{org_uuid}/user_preferences
```

It lists organization members' personal preferences for the organization named by `{org_uuid}`. This endpoint is in beta, and she should record that status in her project notes before the panel ships. The path ends in `user_preferences`, with an underscore, and it sits beside `GET /v1/compliance/organizations/{org_uuid}/users`, which lists an organization's current user members rather than their preferences.